A program that shouldn't depend on an `AWS_REGION` variable in its environment can state the region while constructing its Claude Platform on AWS client. The name to use depends on the Anthropic SDK language:

| SDK language | Region option |
| --- | --- |
| C# | `AwsClientOptions.AwsRegion` |
| Go | `AWSRegion` |
| Java, Rust | `.region()` |
| TypeScript, PHP | `awsRegion` |
| Python | `aws_region` |